**Troubleshooting Guide: Custom Letter Templates in the Prior Authorization Review Skill**

The Prior Authorization Review skill is a Claude Code skill for health insurance payer organizations, kept in the anthropics/healthcare repository. It looks for custom notification letter templates automatically during Subskill 2 (Decision & Notification) and generates the letter from a matching template if it finds one. The questions below help when a letter does not come out as expected.

**Did the letter ignore your template?** When no custom template is found, the skill still generates a letter, based on the decision type and the available data. Check that the file is in the notification letter templates folder, because that is where the skill searches.

**Does the file name say which decision it covers?** Names such as `notification.txt` and `template.txt` won't be recognized, because they lack a decision type keyword. Short names such as `approval.txt` and `deny_letter.txt` are recognized, and so are longer ones such as `medicare_approval_letter.txt`, `commercial_denial_template.txt` and `medicaid_pend_notification.txt`.

**Are the placeholders written exactly?** Placeholders are the bracketed names that the skill replaces automatically. The skill's template guide advises using their exact spelling and brackets, for example `[MEMBER_NAME]`.

**Has the template been tested?** The guide recommends running a test prior authorization request to verify the formatting.